A data engineer at a weather startup reaches Claude through Google Cloud, Anthropic managed. He wants to look up a stored file's details by ID and is unsure where his project and workspace belong in the request.

Get File Metadata, the beta files endpoint `GET /v1/files/{file_id}`, is the right call. On Google Cloud, Anthropic managed, both identifiers are part of the URL, and a gcloud access token authenticates the request:

```bash
curl https://claude.googleapis.com/v1/projects/$ANTHROPIC_GOOGLE_CLOUD_PROJECT/locations/global/workspaces/$ANTHROPIC_GOOGLE_CLOUD_WORKSPACE_ID/invoke/v1/files/$FILE_ID \
    -H 'anthropic-version: 2026-10-21' \
    -H "Authorization: Bearer $(gcloud auth application-default print-access-token)"
```

The host is `claude.googleapis.com`. The project follows `projects/`, the location is `global`, and the workspace ID follows `workspaces/`. After `invoke` comes the endpoint's path, `/v1/files/$FILE_ID`. The shell runs `gcloud auth application-default print-access-token` inline and places its output after `Bearer` in the `Authorization` header.